**Confirming which HIPAA configuration a Claude Enterprise organization has**

Telling the unified HIPAA configuration apart from the earlier (local mode) one is a job for an Owner, because Claude Desktop's label reads the same for both. The Owner opens **Organization settings > Data and privacy** at `claude.ai/admin-settings/data-privacy-controls` and searches for a check mark on the row called **Unified HIPAA configuration**. Sometimes the row doesn't appear even though the unified configuration is in place. If it is absent, the Anthropic account team can answer, and organizations without one should contact Anthropic Support.